**Mods that Claude writes: when they turn on**

Mods written by Claude in Claude Code behave differently by permission mode since version 2.1.321. In auto mode and bypass mode they turn on without asking. This holds even when managed settings include `allowUnsandboxedCommands: false` or `allowManagedDomainsOnly`. In `dontAsk` mode the result is the opposite: these mods do not load.